A freelance game developer has worked out that his Windows machine picks the wrong shell whenever Claude Code's looping plugin tries to restart a task. He wants the exact line that fixes it.

For the Ralph Loop plugin, the README's workaround is to edit the cached plugin's `hooks/hooks.json` so that it uses Git Bash explicitly:

```json
"command": "\"C:/Program Files/Git/bin/bash.exe\" ${CLAUDE_PLUGIN_ROOT}/hooks/stop-hook.sh"
```

The line runs `hooks/stop-hook.sh`, the plugin's Stop hook, which blocks Claude's exit and returns the same prompt for another iteration. Giving the full path to Git Bash addresses the underlying problem: on Windows, the plain `bash` command may resolve to WSL bash, which is often misconfigured, and the hook then fails. Git for Windows has to be installed. The README places the file to edit at `~/.claude/plugins/cache/claude-plugins-official/ralph-wiggum/<hash>/hooks/hooks.json`.